A geocaching puzzle solver calls Claude Haiku 4.5 through the Claude API with three tools: a map lookup, a cipher decoder and a coordinate calculator. Its developer notices that Claude reasons once at the start of the turn and then moves from tool to tool without reasoning about each result.

The app uses extended thinking, the deprecated setting with thinking type `"enabled"` and a fixed `budget_tokens`. Under that setting, reasoning between tool calls (called interleaving) happens only when the request sends the `interleaved-thinking-2025-05-14` beta. Adding the beta makes Claude Haiku 4.5 interleave.

The beta is not needed everywhere. Models that reject `"enabled"` use adaptive thinking, which interleaves with no beta, so sending it to them changes nothing. It also has no effect on Claude Opus 4.6, where only adaptive thinking interleaves.